**Our CI runners can't clone repositories while a job runs. Are Claude Code plugins off the table for us?**

They're still available through a seed. A seed is a plugins directory that you fill at build time and then point Claude Code at with the `CLAUDE_CODE_PLUGIN_SEED_DIR` environment variable. At startup, Claude Code registers the marketplaces (plugin catalogs) found in the seed and loads the plugin caches directly from that directory, in place, with no cloning.

Container images and CI runners that can't clone at runtime are the main use. A seed also works for users who have no account on your git host. Seeded plugins aren't enabled on their own, so list each one you want under `enabledPlugins` in managed settings or the repository's `.claude/settings.json`.